**I've never built an app that runs inside Zoom. What order should I learn things in?**

The zoom-apps-sdk skill in the partner-built Zoom plugin for Claude gives newcomers to Zoom Apps a seven-step quick start path:

1. Run the preflight checks in `RUNBOOK.md`.
2. Read the architecture: the frontend/backend pattern, embedded browser and deep linking.
3. Build a first app, an Express + SDK Hello World, with ngrok set up for local development.
4. Understand running contexts, meaning where your app runs, such as `inMeeting`, `inMainClient` and `inWebinar`.
5. Implement In-Client OAuth with PKCE, including token exchange and storage.
6. Add features from the 100+ SDK methods, which are organized by category.
7. Troubleshoot with the quick diagnostics for common problems.

Preflight checks come before any reading or coding, and OAuth comes after you have a first app built.